**Q: The tool that spins up subagents is called `Task`, right? My older TypeScript Agent SDK code refers to it that way, but a teammate keeps saying `Agent`.**

Your teammate has the current name. In the TypeScript Agent SDK, the subagent tool is named `Agent`, and `Task` is its previous name. The old name hasn't been dropped: `Task` is still accepted as an alias, on the condition that the tool is available to the session. Both names therefore point at the same tool.

The tool's result type follows the current name too. It is `AgentOutput`, exported from `@anthropic-ai/claude-agent-sdk/sdk-tools`, and it holds the result from the subagent.